Tax filers who want to understand how their result was calculated, and to feel assured that their taxes were completed correctly, are the audience for simple explanations of tax calculations that Intuit, Anthropic and Amazon Web Services produced through their combined work. Customers meet these Claude-powered explanations while looking at a summary of their return, during the federal tax review in TurboTax.